The return value of `client.messages.stream(...)` in the Claude API TypeScript SDK is the stream itself, so code assigns it directly to a variable. The asynchronous part comes afterwards, in a `for await` loop that yields one event at a time. Every event carries a `type` field, read as `event.type`, with values such as `content_block_start` and `content_block_delta`.

```typescript
const stream = client.messages.stream({
  model: "claude-opus-5-6",
  max_tokens: 64000,
  messages: [{ role: "user", content: "Write a story" }],
});

for await (const event of stream) {
  console.log(event.type);
}
```